`call-list`, the skill in Anthropic's Small Business plugin that prepares an owner's daily calls, takes two arguments, both optional:

```
--n      (default: 5)      number of leads to surface (1–10)
--date   (default: today)  date to build the call list for (YYYY-MM-DD)
```

With neither argument given, the skill surfaces five leads for today. The count can be set anywhere from 1 to 10, and a different day is written in `YYYY-MM-DD` format.